**Finding your place in a Claude Code conversation with a screen reader**

To return to an earlier turn in the Claude Code VS Code chat panel (screen reader support: extension 2.1.236 or later), use your screen reader's heading navigation; every prompt-and-reply pair carries a hidden heading labeled with its prompt. To read through the conversation at your own speed, press `Tab` until focus lands on it. When you need the latest message or a pending permission prompt, open the Command Palette and run **Claude Code: Focus Last Message**, available from version 2.1.268.